**Setup of the synthetic test data notebook (Python)**

The Claude Cookbook notebook "Generate synthetic test data for your prompt template" (published August 16, 2024) begins by installing three packages, loading environment settings, creating a Claude API client and choosing a model. `load_dotenv()` reads `ANTHROPIC_API_KEY` from a `.env` file if one is present, `CLIENT` holds the `anthropic.Anthropic()` client, and `MODEL_NAME` is set to `claude-sonnet-5-5`.

```python
%pip install -q anthropic IPython python-dotenv

import re
import anthropic
from dotenv import load_dotenv

load_dotenv()  # reads ANTHROPIC_API_KEY from .env if present
CLIENT = anthropic.Anthropic()
MODEL_NAME = "claude-sonnet-5-5"
```